Who approves a tool call at three in the morning, when a scheduled Claude Managed Agents session has no stream listener? Unless the app is built for it, nobody does, and a call with `evaluated_permission: ask` stays paused indefinitely. A timer that lists the events of `running` sessions covers runs with async tools, where a webhook might never arrive, and it must answer each call only once. Replies use `user.tool_confirmation` and deny by default, absent a rule from the user. The timer works alongside a handler, registered in Console, for the `session.status_idled` webhook.